**Design note: a refactoring agent that tidies its own history**

*Goal.* Build an autonomous coding agent on the Claude API that runs for several hours on a large refactoring job.

*Model.* Selecting a Claude model is a trade among capabilities, speed, and cost. Claude Opus 5.6 (`claude-opus-5-6`) is built for long-running agentic coding, has moderate comparative latency, and costs $4 per million input tokens and $20 per million output tokens. Claude Sonnet 5.6 is rated fast and costs $2 and $10. We rank fit for multihour coding above response time and price, so the design uses Claude Opus 5.6.

*History handling.* The first draft had the agent shorten old turns by rewriting them before each new request. That idea carries a risk. Adaptive thinking, in which the model decides how much to think, is always on in Claude Opus 5.6. Thinking blocks are the parts of a response that hold this thinking, and an agent may send them back in later requests. Under preserved thinking, a request to Claude Opus 5.6 that returns thinking blocks after earlier turns were edited can fail with a 400 error. The revised design leaves earlier turns untouched whenever thinking blocks go back, and only adds new turns.

*Limits.* The agent needs to know how much room it has. Claude Opus 5.6 offers a context window of 1M tokens and up to 128K output tokens on the synchronous Messages API. We will obtain the model's limits and capabilities programmatically through the Models API, which exists for that kind of query, so that the agent can ask again if we later switch models.